**"How much longer?" typed in the middle of a build**

A build started through async tools on the Claude Messages API is still going, Claude has called `wait`, and your code is holding that call, meaning it hasn't answered yet. Then the user asks about progress. Stop holding, answer the call, and place the user's words last in the same message, behind any late results. Because the build stays running, Anthropic advises ending the `content` of the wait call's `tool_result` with one space followed by this passage:

```text
If a message from the user follows that you have not answered and it needs a tool call, make that call now. Otherwise write your reply in a response with no call, even if you can only say that the work is still running. Do not call wait in that response.
```